# A Day with Claude Duet

The timeline below illustrates the rhythm of Claude Duet, a proactive agent from Anthropic that is powered by Opus 5.5 and offered as a research preview.

**Morning.** Claude Duet makes the first move. It sends a morning brief that says what needs attention, and it drafts next steps. It can flag the items in the inbox and calendar that need the user, and it can draft replies for the user to approve. The Claude app behaves differently: it waits until the user opens a chat and works on something alongside Claude.

**After the brief.** Claude Duet goes quiet and stays that way until something needs the user.

**When a task comes up.** The user sends a message asking it to set up a meeting or build a dashboard. A brief or a deck is also something it can put together.

**While it works.** What Claude Duet has done, and what it is doing now, is visible to the user, who can steer it.

**At a sensitive step.** Before operations like sending messages or paying, Claude Duet asks the user.

**When the task is finished.** Claude Duet reaches out and shares the result.

**Between check-ins.** Anthropic warns that Claude Duet, as a research preview, can miss something that arrives between its check-ins with the user. It may also misread a thread or miscalibrate what is urgent.